An auditor reviewing a client's crypto books asks whether the costing run hit any snags she should know about. In TRES Finance these are called financial issues: problems detected during cost basis calculation, such as negative balances, missing fiat values and circular transfers. The tres-cost-basis skill of the TRES Finance plugin for Claude Code fetches them with the `financialIssue` GraphQL query, which accepts `limit`, `offset` and `severity`.

```graphql
query FinancialIssues($limit: Int, $offset: Int, $severity: String) {
  financialIssue(limit: $limit, offset: $offset, severity: $severity) {
    totalCount
    results {
      type
      severity
      message
      balanceImpact
      assetClass { id symbol name }
      internalAccount { name }
      tx { identifier timestamp }
      subTx { id amount }
    }
  }
}
```

The response carries `totalCount` and, for each issue, its type, severity, message and balance impact, along with the asset class, internal account, transaction and sub-transaction involved. That lets the auditor trace each problem to a specific transaction.